**Two Bundles are attached to one Slack channel in Claude Tag. One has a credential for `api.example.com` and the other blocks that host. Does the credential get Claude through?**

It doesn't. In an Anthropic-hosted environment, Agent Proxy finds the first precedence level (channel, workspace, Slack defaults, then wider Bundles) where a domain entry or Bundle credential matches the request, and decides from what matches there. Both of your Bundles sit at the channel level, and a matching block entry refuses the request even when an allow entry or credential at that level matches too. If only an allow entry or a credential matches at that level, the request goes through. Read-only entries can carry a priority that the Claude Tag API (beta, Claude Enterprise organizations only) doesn't show, which changes their place in the order.